A developer who spots something to correct or improve in the documentation of Anthropic's Go client library suggests the change by opening an issue. That route is the one given in CONTRIBUTING.md of the GitHub repository anthropics/anthropic-sdk-go. The pages in question are published at platform.claude.com/docs/en/api/sdks/go, which is where the documentation for the Anthropic SDK for Go lives.